**Worked example: reading a chart, then checking it on the web with the Claude Agent SDK**

An analyst has a PNG chart and wants both an interpretation of it and outside data that supports or explains it. The Claude Cookbook's "one-liner research agent" tutorial solves this in Python with one client that combines conversation memory, a system prompt that demands citations, and multimodal analysis.

```python
from claude_agent_sdk import ClaudeAgentOptions, ClaudeSDKClient

MODEL = "claude-opus-5-5"
RESEARCH_SYSTEM_PROMPT = """You are a research agent specialized in AI.
When providing research findings:
- Always include source URLs as citations
- Format citations as markdown links: [Source Title](URL)
- Group sources in a "Sources:" section at the end of your response"""

messages = []
async with ClaudeSDKClient(
    options=ClaudeAgentOptions(
        model=MODEL,
        cwd="research_agent",
        system_prompt=RESEARCH_SYSTEM_PROMPT,
        allowed_tools=["WebSearch", "Read"],
        max_buffer_size=10 * 1024 * 1024,
        setting_sources=[],
    )
) as research_agent:
    await research_agent.query("Analyze the chart in research_agent/projects_claude.png")
    async for msg in research_agent.receive_response():
        messages.append(msg)

    await research_agent.query(
        "Based on the chart analysis, search for recent news or data that validates or provides context for these findings. Include source URLs."
    )
    async for msg in research_agent.receive_response():
        messages.append(msg)
```

**Step 1: the chart.** The two names in `allowed_tools` cover the two halves of the job. `Read` handles image and document analysis, and the first query uses it to examine the PNG file.

**Step 2: the web.** `WebSearch` serves the follow-up query, which looks for news or data that validates the chart's findings or puts them in context. The prompt can say "based on the chart analysis" because the client remembers the first turn.

**The buffer setting.** The chart occupies roughly 200KB as a file, but images are base64-encoded in messages. The encoded form reaches about 270KB or more before message overhead is counted, and growth of this kind can cause buffer overflow errors. The 10MB `max_buffer_size` lets encoded images pass without overflow.